The `/pre-meeting` template in Anthropic's Claude for Financial Advisors plugin sets a wording rule for figures in its Executive Summary. Each figure is described as within or outside the reference that the Data Note names, and never as good or bad. The reference is the yardstick for the household, such as an investment policy statement (IPS) or an assigned model. Where none exists, the summary says "no stated reference on file".